At a small logistics company, a developer found that Claude Code in auto mode kept refusing routine uploads to the team's own storage bucket. Her workaround was to approve the prompts each time auto mode paused, several times a week.

Auto mode relies on a classifier model to approve or block Claude's actions, and repeated blocks usually mean that classifier is missing context about the user's infrastructure. Two remedies address this. She can report the false positives from within Claude Code:

```
/feedback
```

She can also ask an administrator to configure trusted infrastructure, adding the team's repos, buckets, and services through the `autoMode.environment` setting. Sending data to domains, buckets, and services listed there is allowed by default. That allowance covers data flow only; destructive or credential operations on the same infrastructure are not covered.